The blind-spot section appears in each cluster panel of the literature map that Claude draws inline from a set of papers, where a cluster is a group of papers sharing an argument. It gives Claude's reading of what that camp consistently undertheorizes. Gaps of this kind are the ones a researcher tends to stop noticing after spending time inside a literature. Because it is Claude's interpretation, it should be checked against the researcher's own sense of the field.